Claude Platform lists data residency as a stable feature. It is also eligible for zero data retention (ZDR), with the caveat that restrictions apply to Covered Models. The feature itself consists of inference geo, which controls where model inference runs and is set with the `inference_geo` parameter on Claude 4.6 and later models, and workspace geo, which controls where data is stored at rest and where endpoint processing occurs.